With enough eval budget for only a handful of runs, a solo developer of a wine-pairing app has more model and effort combinations on Claude than she can afford to test. Her fallback is to pick a few by instinct.

Paper arithmetic with the rate card is the better filter, and in a cost-reduction search it comes before any spending. It can exclude whole configurations with zero eval runs. She takes the token volumes her app already shows, prices each candidate from the rate card, and drops those that cannot come out cheaper than the current setup by her registered margin.

The arithmetic uses the pricing basis locked for the whole search: one price sheet, cache-adjusted or not, promo or standard. Candidates that survive still need real eval runs to establish their quality and actual cost.